# Three mistakes when fingerprinting a CA you issued yourself

Some Claude Enterprise MCP tunnel installs present your own server certificate, `tls.crt`, signed by your certificate authority (CA), whose certificate is `ca.crt`. To learn which entry under **Certificates** on the tunnel's page belongs to such an install, you print the CA's fingerprint and look for the same 64 hexadecimal characters in that list. On release 3.0.0 or later, the correct command, run from the directory that holds `ca.crt`, is:

```bash
openssl x509 -in ca.crt -noout -fingerprint -sha256 | cut -d= -f2 | tr -d : | tr A-F a-f
```

On an earlier release, skip the command, request the fingerprint from your Anthropic account team, and leave every certificate unrevoked until it arrives.

**Mistake 1: choosing the command by deployment type.** The install may run on Helm or on Docker Compose, but with your own server certificate that makes no difference. The command above replaces both the Helm and the Docker Compose version.

**Mistake 2: reaching for the latest `ca.crt`.** If you have several CAs, the one that counts is the signer of the `tls.crt` this install has deployed. It might be an older CA rather than your newest. A fingerprint taken from the wrong file identifies the wrong CA.

**Mistake 3: stopping after `openssl`.** By itself, `openssl x509` prints a label followed by colon-separated, uppercase output. The trailing `cut -d= -f2 | tr -d : | tr A-F a-f` strips the label, removes the colons and converts the letters to lowercase. The Helm and Docker Compose commands end with these same three filters, so all of them yield a 64-character string in one format.